Three threads that all run during the same 30 seconds of a Claude Managed Agents (beta) session add 30 seconds, not 90, to the time used for runtime pricing. Overlap between concurrent threads is counted once, because the measure is the cumulative time in which any thread was running. The session object reports this duration as `usage.active_seconds`, a number such as `342.5`.